A logistics firm runs a dispatch assistant directly on the Claude API and gets errors when it rewrites old messages that have Claude's reasoning after them. Someone proposes moving to a cloud provider, guessing that the validation is an experiment limited to one endpoint.

The validation is the prefix check on thinking blocks, which confirms that `system`, `tools`, and earlier messages are unchanged since a model with preserved thinking, such as Claude Sonnet 5.6, produced each block. Its status is stable, not beta, on all of these platforms:

- Claude API
- Amazon Bedrock, and Amazon Bedrock (bedrock-runtime)
- Claude Platform on AWS
- Claude Models on Google Cloud, both Anthropic managed and Google managed
- Microsoft Foundry

Moving among them is therefore no substitute for fixing the code. The dispatch assistant should leave earlier messages alone and append its updates at the end.